**What exactly do `approved` and `denied` tell me about who acted on a request?**

*Writing tooltip text for the status badges in our Claude Enterprise admin tool.*

The two statuses aren't symmetrical. In the Spend Limits API, `denied` has a single meaning: an admin declined the member's spend limit increase request.

`approved` means that the request was resolved with approval, which can happen in three ways:

- An admin approved it explicitly.
- Another admin action raised the member's spend limit.
- Anthropic support raised a spend limit on the organization's behalf.

A tooltip such as "An admin approved this request" would sometimes be wrong. "Resolved with approval" covers all three cases.